**Choosing a model to generate evaluation inputs**

When Claude is asked to produce test cases for a prompt evaluation, such as a list of short AWS coding tasks, a faster model is a good fit for the job. Claude Academy's "Building with the Claude API" course makes this recommendation specifically for the dataset generation step, because the output is test data. The model it points to for that purpose is a faster one like Haiku.